A solo developer runs a farm management product with three parts on Claude Opus 4.8: an agent that edits irrigation scripts, an advisor that weighs crop rotation plans, and some small helper calls. She wants a way to decide how much capability each part gets and how much it costs.

The effort parameter is that control. It tunes intelligence against token spend, giving up capability in exchange for faster speed and lower cost. On Claude Opus 4.8 the levels are `low`, `medium`, `high`, `xhigh` and `max`.

The script-editing agent is coding and agentic work, so it starts at `xhigh`. The rotation advisor is intelligence-sensitive, and most such use cases call for a minimum of `high`. From those starting points, she experiments with the other levels to tune token usage and intelligence further, including on the helper calls.